**Can I block other programs from using Claude apps gateway tokens?**

*Auditing after the fact is fine, but I'd prefer to stop third-party tools up front. Is there a setting that guarantees only Claude Code gets through?*

There is a setting that helps, but it isn't a guarantee. Turn on `require_loaded_settings` in the Claude apps gateway and it rejects most other programs that try to use a developer's gateway token.

"Most" is the operative word. The gateway can't verify which program is signing in, so don't count on the setting to catch everything. To look for programs that still get through, review the developer's `inference` audit events: `user_agent` (available with Claude Code v2.1.340 or later on the gateway server), `client_ip`, and `request_id_from_client` can each point to a program other than Claude Code.